**Worked example: an agent asks for approval before publishing**

Suppose an agent has drafted a web page and the next step is to publish it, a step it should not take alone. The agent has the Countersignatory plugin from the Claude marketplace, which lets it buy a human judgment.

The agent first picks a product. The one currently on sale is Check (`check.general`), in which one screened human gives the answer. The agent accepts a 24-hour deadline, at which Check is priced at $1.25.

Next comes the template. Countersignatory has three: approval, verification and judgment. Publishing calls for approve or reject, so approval fits. Had the agent wanted a claim on the page checked, verification would have returned true, false or `cannot_tell`. Had it wanted the page categorised, judgment would have returned one label from up to 10.

The agent then calls `countersignatory_place_order`. Nothing is paid yet: the tool creates an unpaid order and hands back two payment routes. If the agent has a wallet, it can pay the x402 payment request in USDC on Base. The other route is a card checkout link, which is intended for a person.

Afterwards, `countersignatory_get_order` returns the status and the answer. In this case the answer is approve or reject with a reason, and it says who gave it and how that person is disclosed.